`migrate.grantTo` and `store.migrate_grant_to` do the same job on different platforms of self-hosted Claude Managed Agents: each names the database role that your servers use. The first belongs in the server values file on Kubernetes, the second in `compose.config.yaml` on Docker Compose. Set the one for your platform at every upgrade if migrations run under a separate database role, since the servers need privileges on new tables in order to start.